**Q: I started a spreadsheet of every situation where my Claude Fable 5 workflow should ask for approval. It's getting huge. Better way?**

Skip the spreadsheet. For checkpoints, meaning the moments when a long-running workflow stops for a person, Claude Fable 5 doesn't need every case enumerated. Three categories in two sentences do the job:

```text
Pause for the user only when the work genuinely requires them: a destructive or irreversible action, a real scope change, or input that only they can provide. If you hit one of these, ask and end the turn, rather than ending on a promise.
```

The first sentence defines when stopping is justified. The second defines how to stop: Claude Fable 5 asks its question and ends the turn, instead of closing with a promise of later work.